**Two ways to keep a Claude API prefix cacheable**

Prompt caching in the Claude API is a prefix match: the cache key comes from the exact bytes of the rendered prompt up to each `cache_control` breakpoint, and a change at one position invalidates everything after it. Two common designs apply this rule by keeping whatever changes behind whatever stays fixed.

The first design serves many requests that open with the same large preamble, such as few-shot examples, retrieved documents or instructions, and close with a different question. The breakpoint goes where the shared material ends. If it sits at the end of the full prompt, the question becomes part of the cache key, so each request writes its own entry and no request ever reads one. One user message with two text blocks solves this:

```json
"messages": [{"role": "user", "content": [
  {"type": "text", "text": "<shared context>", "cache_control": {"type": "ephemeral"}},
  {"type": "text", "text": "<varying question>"}
]}]
```

Only the first block is marked. The second is different on every call, so it carries no marker.

The second design serves a conversation in which the operator (the application calling the API) has a new instruction partway through, for example a mode switch, updated context or dynamically injected state. On models that support it, the application appends `{"role": "system", "content": "..."}` to `messages[]`; this entry is called a mid-conversation system message. Rewriting the top-level `system` parameter would alter bytes that render ahead of the whole history, and every cached turn would be processed again uncached. The appended message lands after the history, so the cached prefix survives. Claude Sonnet 5 does not support these messages.